The first letter of a word following a space is where a fixed string value most typically changes case in schema-constrained output from Claude Fable 5.2 and other Claude 5.5 and earlier models, including Claude Mythos Preview. Moving the schema from a JSON output to a tool marked `strict: true` doesn't avoid the change, because it occurs in both. Swapping `enum` for `const` doesn't either, since string values under both keywords can be altered this way. The cause is that structured outputs on these models leaves capitalization unguaranteed.